**I wrote my own tool loop for one tool. How much changes when I want two or three?**

Very little. The loop around the Claude API stays the same; the new piece is a function that dispatches on the tool name, so your code runs whichever tool Claude requested. In TypeScript, a switch statement does it:

```typescript
function runTool(name, input) {
  switch (name) {
    case "get_weather":
      return getWeather(input.city);
    case "get_forecast":
      return getForecast(input.city);
  }
}
```

`getWeather` and `getForecast` are your own functions, and `name` and `input` come from each `tool_use` block in Claude's response. Adding a third tool takes two edits: put its definition (name, description and input schema) in the `tools` array sent with the request, and add a matching `case` to the switch.